# Troubleshooting: a Bedrock or Vertex feature is missing from the Anthropic Go SDK

**Symptom.** A Go program uses anthropic-sdk-go to reach Claude through Amazon Bedrock or Vertex, and a client, endpoint or diagnostic helper that it expects is not there.

**First check.** Compare the installed SDK version with the release that introduced the feature.

**The `AnthropicBedrockMantle` client cannot be found.** That Bedrock client was added in version 1.32.0 on 2026-04-07. Earlier versions predate it.

**Beta headers on Bedrock are handled differently than expected.** Version 1.17.0 (2025-11-05) changed the Bedrock support to re-route beta headers through the request body. A version older than 1.17.0 lacks that change.

**A Vertex endpoint is not supported.** Vertex endpoints arrived in separate releases, nine months apart. The global region endpoint came in 1.5.0 (2025-07-03), and the US multi-region endpoint came in 1.30.0 (2026-04-03). A project on any version from 1.5.0 through 1.29.0 has the first but not the second.

**There is too little information to diagnose a failed call.** Version 1.5.0 also added `RequestID` to API errors and a debug log helper.

**The request body needs finer control.** The SDK gained helpers for this over several releases:

- An escape hatch for null slices and maps was added in 1.5.0 (2025-07-03).
- Optional JSON HTML escaping was added in 1.8.0 (2025-08-08).
- The `param.SetJSON` helper was added in 1.20.0 (2026-01-29).

**Fix.** Upgrade to the highest version among the features needed. A service that needs both the Vertex US multi-region endpoint and `AnthropicBedrockMantle` should move to 1.32.0 or later.